Reading the workflow the agent wrote is the first step in tuning a dynamic workflow run in Claude Managed Agents. Dynamic workflows let an agent run many agents in phases in the background, following a workflow that the agent itself authored. Whether the aim is lower cost, more speed or higher quality, that reading comes before any change is made.